Gardeners photograph a sick plant, and a Claude-based app suggests what is wrong with it. Reviewing eval transcripts, the developer cannot judge any diagnosis because the photo that prompted it is nowhere in sight.

A file that a test case feeds into the app is an input artifact. In the claude-api skill's eval format (`/claude-api build-eval`), input artifacts are declared on the case's row in `results.jsonl`, in an `attachments` list with a `kind`, a `ref` and an `alt` description:

```json
"attachments": [{"kind":"image","ref":"baseline/inputs/case_7.png","alt":"tomato leaf photo"}]
```

A PDF input has the same shape with `"kind":"pdf"`. The `ref` path is relative to the flow root, `.claude/hillclimb/<flow>/`. The full report viewer (`build-report.mjs`) shows the artifact above the first user turn, ahead of the conversation. With the lite report nothing is rendered, and the reviewer opens the referenced file directly.